# Worked Example: The Nike Q2 FY24 Earnings Update File

The earnings-analysis skill, found in the earnings-reviewer agent plugin of Anthropic's financial-services GitHub repository, specifies how a finished earnings update is named and arranged. An earnings update is an equity research report on the quarterly results of a company already under coverage. This example follows the skill's own sample, Nike's second quarter of FY24.

**Naming the file.** The pattern and the skill's example are:

```
[Company]_Q[Quarter]_[Year]_Earnings_Update.docx
Nike_Q2_FY24_Earnings_Update.docx
```

`Nike` fills the company slot, `2` follows the `Q`, and `FY24` fills the year slot.

**Opening the file.** A report built to the skill's layout would read in this order:

- Page 1 summarizes the earnings with the rating, price target and key takeaways.
- Pages 2-3 give the detailed results analysis.
- Pages 4-5 cover key metrics and guidance.
- Pages 6-7 assess the updated investment thesis.
- Pages 8-10 present valuation and estimates.
- Pages 11-12 hold an appendix, which is optional.

**Counting the contents.** The DOCX report is the primary deliverable and runs 8-12 pages. It embeds 8-12 charts and 1-3 summary tables, and it includes a complete sources section whose entries are clickable hyperlinks. A Nike report with four tables, or with plain-text URLs in its sources, would fall outside the specification.

**Adding a model.** An XLS model update may accompany the report, but the skill lists it as an optional deliverable for earnings updates.